Re-syncing a Claude Enterprise organization marketplace from GitHub or GitLab doesn't wipe per-group plugin settings. Even when a plugin disappears in a sync, the settings are retained and come back into force if a same-named plugin returns to that marketplace. What does clear these group-level overrides is removing the group itself: they vanish from all plugins, and people who were in it fall back to the org-wide installation preference, unless a different group of theirs sets one.